**Why Claude Code formed an agent team you didn't request**

Teammates can appear in a Claude Code session even though you never asked for a team, and no confirmation prompt precedes them. The cause is that Claude gives names to ordinary subagents on its own initiative in order to message them later. With the experimental agent teams feature active (`CLAUDE_CODE_EXPERIMENTAL_AGENT_TEAMS=1`), any call to the Agent tool carrying a `name` starts a teammate, unless that call is a fork or itself passes `isolation`. Getting subagents rather than teammates requires disabling agent teams.